Lena opened a bakery last year and has a logo, a short list of colors, and nothing resembling a brand book. She'd like Claude's flyers and slides to look like her shop, but she assumes she has too little material.

She has enough to create a design system in Claude Design, a beta feature on Pro, Max, Team, and Enterprise plans that captures colors, typography, components, and layout patterns for Claude to reuse. Setup requires at least one of these sources:

- A codebase with a design system or component library
- A slide deck or document that reflects the visual identity
- Brand guideline assets, such as logos, color palettes, and typography specs

Lena's logo and palette fall into the third group, so she can begin today. One source is sufficient to start, although adding more, like a document in her shop's style, gives Claude more to work with.